"Something went wrong, please contact us" is all that a home-brewing journal shows when a brewer's Claude login can't be renewed. The two-person team would like brewers to fix this themselves.

With Sign in with Claude, a beta service, the recovery from an `invalid_grant` refresh error is a new sign-in with offline access. Offline access is the approval that lets the app keep its access through refresh tokens; a sign-in without it creates no lasting connection, so the team must include it. The error screen becomes a signed-out screen that leads to this sign-in, and the app stores only the newest refresh token afterward.

One condition changes who begins the flow. If the journal keeps tokens on each device, such as a phone and a brewery tablet, the brewer should be the one to start the sign-in, because it ends their tokens on the other devices.